Labelling an Anthropic Workspace in Terraform with its own string key-value pairs, such as an environment and a team, is allowed as long as no key starts with `anthropic`. The color that stands for the Workspace in the Anthropic Console is set separately, as a hex code. On the Anthropic Terraform provider's `anthropic_workspace` resource, the pairs go in `tags` and the color goes in `display_color`. The values below are the samples from the reference example.

```terraform
resource "anthropic_workspace" "example_workspace" {
  name          = "Workspace Name"
  display_color = "#6C5BB9"
  tags = {
    env  = "prod"
    team = "platform"
  }
}
```